# Decision Guide: Roles and Host Controls in the Zoom Video SDK for Web

A moderation panel built on the Zoom Video SDK for Web has to find out who holds which role and then call the matching control on `VideoClient`. This guide draws on the API reference in the partner-built Zoom plugin for Claude.

**Is the question about the current user?** Three boolean methods answer it: `isHost()`, `isManager()` and `isOriginalHost()`. For that user's full record, call `getCurrentUserInfo()`.

**Is it about someone else?** `getUser(userId)` fetches one person, `getSessionHost()` fetches the host, and either may return `undefined`. `getAllUser()` lists everyone as a `Participant[]`. The resulting `Participant` has its own boolean `isHost` field, alongside `displayName`, the state flags `bVideoOn`, `muted`, `sharerOn` and `bShareAudioOn`, and an `audio` value of `''`, `'computer'` or `'phone'`. Its `userId` is a number. Details of the session itself come from `getSessionInfo()`.

**Which action is needed?**

| Goal | Call |
|---|---|
| Make a user the host | `makeHost(userId)` |
| Make a user a manager | `makeManager(userId)` |
| Take the manager role away | `revokeManager(userId)` |
| Remove a user from the session | `removeUser(userId)` |
| Change a display name | `changeName(name, userId?)` |
| Take the host role back | `reclaimHost()` |

Every one of these returns an `ExecutedResult`. Only the original host can use `reclaimHost()`, so `isOriginalHost()` is the check to pair with it:

```typescript
if (client.isOriginalHost() && !client.isHost()) {
  client.reclaimHost();
}
```